**Handling a `citations_delta` in a Messages API stream**

A delta typed `citations_delta` is how the Claude Messages API sends a document citation when the response is streamed and citations are enabled. A citation is a pointer from a claim in Claude's answer to the passage that supports it. The delta travels inside a `content_block_delta` event and holds exactly one citation. On receiving it, the client adds that citation to the `citations` list of the `text` content block that is currently being streamed.

```sse
event: content_block_delta
data: {"type": "content_block_delta", "index": 0,
       "delta": {"type": "citations_delta",
                 "citation": {
                     "type": "char_location",
                     "cited_text": "...",
                     "document_index": 0,
                     ...
                 }}}
```